**Old uploads counted as unclassified**

An analyst at a manufacturing firm built a chart of how many files uploaded to claude.ai carry a classification. The oldest months show nearly zero, because her script counts a file as unclassified whenever the response has no classification field.

That count overstates what the Compliance API knows. The field is `purview_sensitivity_labels`, which reports Microsoft Purview sensitivity labels (MIP labels) in beta for Claude Enterprise organizations. When it is absent or `null`, Anthropic recorded no answer for the file. Causes include an organization that doesn't get labels, an upload from before labels were on, and some ways of adding a file. A file without the field can still have a label.

Her script should handle the missing key and the `null` value identically and assign both to a separate category, such as "no answer recorded". Uploads that predate labels then stop dragging down the chart as if they were known to be unlabeled.